A backend developer at an events company suspects her hashing step is producing the wrong output, but random inputs give her nothing to compare against. Her Zoom login uses PKCE (Proof Key for Code Exchange) with the S256 method, where the code challenge is the SHA256 hash of a secret code verifier.

A fixed test pair solves this. The Zoom plugin's PKCE guide in Anthropic's knowledge-work-plugins repository hashes a known verifier in Node.js and checks that the result equals the known challenge:

```javascript
const crypto = require('crypto');

const verifier = "dBjftJeZ4CVP-mB92K27uhbUJU1p1r_wW1gFWFOEjXk";
const expected_challenge = "E9Melhoa2OwvFrEMTJguCHaoeK1t8URWbuGJSstw-cM";

const computed_challenge = crypto
  .createHash('sha256')
  .update(verifier)
  .digest('base64url');

console.log(computed_challenge === expected_challenge); // Should be true
```

The digest is requested in `'base64url'` encoding, and the comparison should print `true`.